**Q: As I remember it, listing all the meeting summaries on a Zoom account has no bare scope, only the suffixed ones. Is that right?**

That matches the granular OAuth scopes reference in the partner-built Zoom plugin for Claude, kept in anthropics/knowledge-work-plugins. For the endpoint "List an account's meeting or webinar summaries", it shows exactly two scopes:

```
meeting:read:list_summaries:admin
meeting:read:list_summaries:master
```

An unsuffixed `meeting:read:list_summaries` does not appear for it. This differs from the endpoint that gets a single summary, which the same reference lists with a plain `meeting:read:summary` alongside its `:admin` and `:master` variants.